A data engineering manager keeps his team's pipelines on Google Cloud and wants Claude Code to use the logins, roles and bill they already have there. A colleague's old notes mention Vertex AI, and he is unsure which product that means now.

The option he needs is Google Cloud's Agent Platform, formerly Vertex AI, which is best for GCP-native deployments of Claude Code. Billing is pay-as-you-go through GCP, and costs are tracked in GCP Billing. It runs in multiple GCP regions. Authentication uses GCP credentials, and the enterprise features are IAM roles and Cloud Audit Logs.

For setup, he can run `claude` and choose **3rd-party platform** at the login prompt to start the interactive wizard, which covers Google Vertex AI. His team should know that this route does not include Claude on the web.